**Three moments in the life of a Claude Managed Agents application (Ruby)**

Work in a Managed Agents application happens at different times, and each call has its proper moment. An *agent* is the stored configuration (model, system prompt, tools), an *environment* is a separately created resource with settings such as networking, and a *session* is a run that refers to both.

**Moment 1: a definition is written or changed.** In the recommended setup, agents and environments are described in files kept under version control, and the Anthropic CLI command `ant apply` syncs them. Creating and updating these resources is called the *control plane*, and the `ant` CLI owns it. Creating them from Ruby with `client.beta.agents.create` and `client.beta.environments.create` remains available for cases where provisioning must be programmatic.

**Moment 2: setup finishes.** Both resources now exist, and the agent must, because no session can start without one. Agents are persistent, so the agent ID is saved somewhere the application can read later. If Ruby code performs the creation, this setup stage is where `agents.create` runs in production, once.

**Moment 3: a request arrives.** The handler starts a session with the saved ID. This is the *data plane*, which belongs to the application's own code:

```ruby
session = client.beta.sessions.create(
  agent: ENV.fetch("AGENT_ID"),
  environment_id: ENV.fetch("ENVIRONMENT_ID"),
  async_tools: {type: "enabled"},
  title: "Invoice question"
)
```

`AGENT_ID` and `ENVIRONMENT_ID` are variable names chosen by this application to hold the saved IDs. Moment 3 repeats for every request, and each `client.beta.sessions.create` call points at the same stored agent. An `agents.create` call has no place in this request path.